Before rewording anything, the developer of a bicycle-repair helper wants a yardstick. Her Claude prompt condenses service manuals into a set of repair cards, a graded test set asks questions against those cards, and she can't say which score changes would be mere luck.

The `/claude-api hillclimb` workflow, which iterates on a Claude app against a fixed eval, gets that yardstick with no-change rebuilds before round 1:

1. Leave the card-writing prompt exactly as it is.
2. Rebuild the baseline cards two or three times.
3. Score every build by the same procedure.

The spread across those scores is the build variance, and it is the floor that the effect of a single edit must clear. This applies whenever the tuned prompt stochastically generates the thing being scored, such as a memory store, retrieval index or synthesized corpus.